**A preserved-thinking probe run that prints a plan and sends nothing**

Running the Python preserved-thinking probe and seeing only a printed plan is the expected result of a bare invocation. The probe replays captured Claude API requests to check whether thinking blocks on models such as Sonnet 5.5+ still match their history, and those `/v1/messages` replays cost money. To keep a first run small, limit the number of requests with `--max-requests` or the number of conversations with `--max-conversations`. To make `drop_block_probe.py` transmit requests at all, add `--yes`.